**Q: How would I get Claude to click through websites and fill in forms? I'd like a full working example rather than a snippet.**

Start with the Browser Use Demo in Claude Quickstarts, the GitHub repository anthropics/claude-quickstarts. The README describes it as a complete reference implementation for browser automation powered by Claude. It demonstrates how to give Claude four abilities: navigating websites, inspecting and interacting with DOM elements (the elements that make up a web page), extracting content, and filling forms. Claude does this through a custom browser tool backed by Playwright. Running the demo, like any of the quickstarts, requires a Claude API key.